**Does "all Mythos models" apply to compaction on Google Cloud?**

*My notes say every Mythos model supports compaction on Claude Models on Google Cloud (Anthropic managed). Can someone confirm?*

Your notes need one correction: Claude Mythos Preview is not listed for that platform, while Claude Mythos 5.2, 5.1 and 5 are. Compaction, the automatic summarizing of older context, is in beta on Claude Models on Google Cloud (Anthropic managed) for both the Messages API and Managed Agents. Alongside those three Mythos versions, both products cover Claude Fable 5.2, 5.1 and 5, Claude Opus 5.6, 5.5, 5, 4.8, 4.7 and 4.6, Claude Sonnet 5.6, 5.5, 5 and 4.6, and Claude Haiku 5.5. Claude Haiku 4.5 is supported too, but in Managed Agents only.